**Rate limits, ramp limit and Priority Tier: Claude Opus 5.6 at a glance**

Rate limits for Claude Opus 5.6 on the Claude API are held in common with Claude Opus 5.5, and that includes any custom limits. The ramp limit is different: Claude Opus 5.6 has its own, so heavy traffic should be moved gradually. Priority Tier is not supported on Claude Opus 5.6. An organization migrating from Claude Opus 4.8, 4.7, 4.6, 4.5 or 4.1 with a commitment has to plan capacity separately.